# Questions from someone who just created a Claude Team organization

**I own the organization. Why can't I find the migration in my settings?**
You may still be signed in to the personal account you created it from, where Close your personal account doesn't appear. Click your initials or name in the lower left corner, select the organization, and open Settings > Account. Use the web or Claude Desktop, since the mobile apps can't start a move. Opening that option closes nothing until you confirm.

**I switched, and it's still absent.**
Owners need a seat too, so confirm that you have one and that both accounts use the same email address. If you subscribed through the Apple App Store, the item to look for is "Move to [your organization]." A banner reading "Choose what happens to your personal data" should be used when it shows. Failing all that, the organization's settings may be the reason, which is a question for an admin.

**My old chats were under Gmail. Where did they go?**
They are unchanged in your personal account, along with any subscription. A Team plan has to be created with a work email, and Claude files chats and projects by login address. The account menu shows your current address; log out and log in with the Gmail one. You can't migrate chats across addresses or change an account's email.

**What happens to the Max plan I bought directly from Anthropic on my work address?**
The move cancels it automatically, as it does for directly purchased Pro and Ultra plans. A prorated refund for unused time is issued roughly 24 hours after cancellation, and your bank may need several more business days to display it.